A florist named Grace tracks orders in a niche app and wants those figures in her recurring report. The app isn't connected to Claude, and she doesn't see it listed among the supported tools, so she assumes she is out of luck.

The report-pack skill in Anthropic's Small Business plugin says otherwise. It describes the connectors it names, the links between Claude and an owner's tools, as "the tested paths, not a wall." When an owner wants the flow to use a tool that isn't connected or listed, the skill tells Claude to offer `build-connector`, another skill that sets up the connection. Grace's request should therefore lead to an offer to run `build-connector` for her order app, not a refusal. Once that connection exists, the app takes part in report-pack like any other optional connector.